Finding two different Anthropic account numbers in AWS CloudTrail is expected when a Claude Platform organization brings both an Amazon S3 bucket and its own encryption key. The key's calls show `915198916910`, while role assumptions for the bucket show `804820989669`, the account named in the Claude Console's setup files. A caller that is neither Anthropic nor your team calls for a message to your Anthropic account team. This review of your own logs is the access check for Enterprise Frontier Safeguards, which is in beta.